Version 5.x support for parallel tool use, where a single Claude API response can request several tools, spans five model families:

- Fable: `claude-fable-5-2`, `claude-fable-5-1`, `claude-fable-5`
- Mythos: `claude-mythos-5-2`, `claude-mythos-5-1`, `claude-mythos-5`
- Opus: `claude-opus-5-6`, `claude-opus-5-5`, `claude-opus-5`
- Sonnet: `claude-sonnet-5-6`, `claude-sonnet-5-5`, `claude-sonnet-5`
- Haiku: `claude-haiku-5-5`

In addition to these thirteen models, `claude-mythos-preview` supports the feature as well.